An administrator at a company that builds a help-desk assistant for banks is configuring a Claude Platform workspace for a new customer. She tries to switch on the extra safeguards program, and Anthropic refuses the change. She then tries to turn off Anthropic's human review setting for that workspace, and that is refused too.

Both refusals can share one cause. When a platform offers Enterprise Frontier Safeguards (EFS) to its customers, Anthropic refuses two workspace changes while the Compliance API is off: turning on EFS, and turning off Anthropic Human Review. The fix is a matter of order. She turns on the Compliance API first, and afterwards repeats the change to the workspace, whether that is enabling EFS or disabling Human Review.